A computer use agent can lower its token usage and still run into the Claude API's caps on the number of images and the size of a request. This happens when old screenshots were cleared: they stop costing the tokens they once did, thinking stays valid, and yet each one is still counted against those caps. The feature with this trade-off is tool result clearing. It works as a token saver in a long loop, but another method must shorten the history itself.